**Q: I thought the Claude Console was just a front end for the Admin API, so anything it does I could script. Is that true for creating a workspace linked to one customer?**

Usually, but there is one exception. On Claude Platform, both the Claude Console and the Admin API can create a workspace with Enterprise Frontier Safeguards (EFS) that is linked to a customer who holds their own bucket. If the Admin API create request comes back with `baa_confirmation_required`, create that workspace in the Claude Console instead. There, follow **Create workspace** on the Workspaces page and select the customer-exclusive option, **Enterprise Frontier Safeguards**, the customer's bucket for both storage settings, and any key.